**How the server proves its identity to AWS, Google Cloud and Azure**

An operator connecting self-hosted Claude Managed Agents to a cloud secret manager needs to know how the server signs in. On AWS and on Google Cloud, the method matches the one that the server uses for inference, and this covers both AWS Secrets Manager and Google Cloud Secret Manager. On Azure, the method matches the one used for Microsoft Foundry: the server reaches Azure Key Vault through Microsoft Entra ID.